**Troubleshooting: sessions or resources missing from an Amazon Bedrock session list**

Applies to: Managed Agents on Amazon Bedrock, List Sessions endpoint (`GET /anthropic/v1/sessions`, beta in the Claude API).

**A session that exists does not appear.**
It may have been archived. Archived sessions are left out unless the request includes `include_archived=true`. With that parameter set, `archived_at` separates the two kinds: it holds a timestamp for an archived session and null for any other.

**The list stops at 100 sessions.**
One page never holds more than 100 results, because `limit` has a default and a maximum of 100. A larger `limit` is not the fix. Take the `next_page` value from the response, an opaque cursor of the form `page_...`, and send it as the `page` query parameter. Repeat until `next_page` comes back null or is missing. If `prev_page` is null or missing, the client is looking at the first page.

**Sessions started by others are absent, or are present when unwanted.**
Check the `created_by_me` query parameter. Set to true, it restricts results to sessions that the caller created. Its default is false, which applies no such restriction. Each item also has a `created_by_me` boolean, true when the caller issuing this particular list request is the session's creator, so an unfiltered list can be sorted out afterwards.

**A session with resources shows `"resources": []`.**
The list reports memory store resources and nothing else. A session whose resources are all of some other kind therefore comes back with an empty array. Memory stores themselves are abbreviated to three fields:

```json
{
  "id": "sesrsc_011CZkZB2nPq8yVxKdE4wQ1a",
  "memory_store_id": "memstore_01Wf3kQ8tZxB2mVr7HcJ4aNd",
  "type": "memory_store"
}
```

Retrieve the individual session to read all of its resources in full.